# Briefing: what the Adaptyv EGFR competition showed

The binder-gauntlet skill in anthropics/life-sciences draws on round 2 of the Adaptyv EGFR competition twice in its thresholds reference, once for expression and once for affinity.

**Expression was high.** The reference calls this round the one large public test of expression for modern de novo minibinders. After designers added an expression proxy, 378 of 400 designs expressed. Adaptyv's blog posts on the competition recommended SolubleMPNN as a final check.

**Ranking scores did not track affinity.** The organisers compared their ranking metrics (ipTM, iPAE and ESM2 pseudo-log-likelihood) with measured KD, the dissociation constant, and found no significant correlation for any of them. This agrees with the statement that ipTM "does not correlate with the interaction affinity", which the reference cites to the BindCraft paper (Pacesa et al., Nature 2025). The reference concludes from both that such filters are pass/fail enrichers, not affinity predictors.

**Stability context from other studies.** Typical de novo miniproteins, according to the reference, have a melting temperature (Tm) above 70 °C, with many above 90 °C. They resist trypsin and last weeks at room temperature. Supporting work includes Rocklin et al. (Science 2017), which tested more than 15,000 designs for protease stability by display, and Tsuboyama et al. (Nature 2023), which made 776,298 stability measurements on domains of 40–72 amino acids.

**Simulation is kept to a narrow job.** The reference's authors know of no published evidence that molecular dynamics lifts hit rate beyond the standard filters, and they direct that it be used as a red-flag screen only.